A QA engineer maintains two nearly identical Claude Code skills for reviewing tests, a quick one and a thorough one. He picks between them depending on the effort setting he is working with, and every edit has to be made twice.

One skill can cover both cases with `${CLAUDE_EFFORT}`. In Claude Code skill content, this variable expands to the current effort level, which is one of `low`, `medium`, `high`, `xhigh`, or `max`. The instructions can then adapt to whichever setting is active.

```yaml
---
name: review-tests
description: Review the test suite
---

The current effort level is ${CLAUDE_EFFORT}.
At low or medium, list only failing tests.
At high, xhigh, or max, also look for missing coverage.
```

Claude Code fills in the active level, so Claude reads, for example, `The current effort level is high.` and has the matching instruction right below it.